**The prompt eval workflow**

The prompt evaluation (eval) workflow taught in Claude Academy's Claude with Amazon Bedrock course is a five-step loop for measuring and improving a prompt. You first draft an initial prompt. Next you create an evaluation dataset of sample inputs, then feed that dataset through Claude to collect responses. The fourth step passes those responses to a grader, which scores their quality. In the fifth step you change the prompt and repeat the process, so each version of the prompt gets its own score.